JSON output on reasoning tasks, tool use in chat and mid-turn user messages are among the subjects where prompting Claude Sonnet 5.5 is not the same as prompting Claude Sonnet 5. A developer upgrading between the two also has complex visual inputs, tool-call handling, verification on coding tasks, safeguard refusals, user-facing progress updates, running without up-front thinking, initiative and scope, and effort calibration to consider. Anthropic treats all eleven subjects in "Prompting Claude Sonnet 5.5."